A managing partner at a patent boutique is tired of juggling one tool for writing applications, another for litigation and a spreadsheet for tracking what competitors have filed. She asks a colleague whether any single AI product covers the whole span of her firm's work.

Her colleague points to Solve Intelligence, a medium-sized legal-industry company in North America that builds on the Claude Platform. Anthropic's customer case study describes its AI as reaching every stage of a patent's life. That starts with drafting the application and continues into prosecution, where attorneys answer office actions. It also covers litigation, where the product charts claims, and portfolio work, where it maps a client's patents against the competitive landscape. Each of the jobs she splits across separate tools falls within that range.